**A handoff conversation: an agency transfers a Claude Haiku assistant to its client**

An agency has run a client's help-desk assistant through the agency's own account. The client now wants to run it through the client's account. The assistant recently moved from Claude Haiku 4.5 to Claude Haiku 5.5, and its saved conversations include thinking blocks, the `thinking` content blocks that the model returns.

**Client engineer:** We plan to import your open conversations and continue them from our account on Monday.

**Agency engineer:** Check one thing first. A thinking block from Claude Haiku 5.5 works in the account that generated it, or in an account linked to that account. It works nowhere else. Are our accounts linked?

**Client engineer:** They aren't.

**Agency engineer:** Then the blocks in those saved conversations won't work from your side. Each stored conversation should be replayed through the account that produced it, which for the open tickets is ours.

**Client engineer:** So your account finishes the open ones, and ours takes conversations that start after the cutover.

**Agency engineer:** Yes. Now the configuration file. Its `max_tokens` value, its recorded prompt sizes and the monthly cost estimate all date from Claude Haiku 4.5.

**Client engineer:** Are they wrong?

**Agency engineer:** They're out of date. Claude Haiku 5.5 uses a newer tokenizer, the part that splits text into tokens, and the same text comes to approximately 30 percent more tokens, depending on content. Anything expressed in tokens needs another look. The old `max_tokens` value is still valid, but thinking tokens count toward it, so a small limit can stop after a `thinking` block and before any text.

**Client engineer:** I'll recount the prompts and redo the estimate before we set the budget.